The cold-start-interview skill of the privacy-legal plugin, in the GitHub repository anthropics/claude-for-legal, tells Claude to begin setup with a "fork-first" preamble of 3-4 short lines before any question is asked. The preamble states that privacy-legal is for people who run the privacy program: privacy impact assessments (PIAs), data processing agreement (DPA) reviews, data subject access request (DSAR) responses and regulatory gap analysis. Anyone outside that area is pointed to `/legal-builder-hub:related-skills-surfacer`. The skill instructs Claude to show nothing further until the user has picked quick or full setup.